For a remote MCP server that should work in Claude with an authentication type supported by default, there are three choices. A server that needs no sign-in at all, called an authless server, uses the type `none`. A server that uses OAuth 2.0 and lets clients register dynamically under RFC 7591 uses `oauth_dcr`. A server that uses OAuth 2.0 with a Client ID Metadata Document uses `oauth_cimd`.